A range built from several estimates holds up when every source is included, the method for excluding outliers is documented, midpoints use correct averaging, and the bounds are either the true minimum and maximum or a documented subset. A recalculated result holds up when it agrees with the stated figure, is rounded consistently and shows no order-of-magnitude error; if it disagrees, the next step is to look for a difference in methodology. These tests are the consensus and output parts of the verification checklist in the pitch-deck skill of the Pitch Agent plugin, found in `calculation-standards.md` in anthropics/financial-services.